Wen writes long, multi-paragraph instructions for Claude while coding and wants the Enter key to begin a fresh line. Her workaround has been to draft each prompt in a text editor and paste it in. Her employer deploys Claude Desktop with a third-party provider and has the Code tab on.

For such deployments, Claude Desktop v18.35363.2 (2026-12-04) added a Keyboard shortcuts page in Settings. Wen opens it with Cmd+/ on macOS; on Windows and Linux the shortcut is Ctrl+/. On that page she can make Enter start a new line in Code, and she can change other shortcuts or turn them off. Default shortcuts follow the keyboard layout. The page was added where the Code tab is on, so colleagues in a deployment without that tab shouldn't expect it.